**Q: My shell prints a colorful banner at startup, and my checkout tool is chatty. Will all that noise confuse Claude Code when my WorktreeCreate script reports the path?**

The banner won't. For a WorktreeCreate command hook (`type: "command"`), Claude Code takes the worktree path from the last non-empty line of stdout, and it strips ANSI escape codes before reading that line. Shell startup banners printed before your final `echo` are ignored. The checkout tool's output, like any other hook output, should be redirected to stderr so it can't interfere with the path. Print the directory last:

```bash
svn checkout https://svn.example.com/repo/trunk "$DIR" >&2 && echo "$DIR"
```

A hook that fails or produces no path makes worktree creation fail with an error.